**I'm new to Isometric and was browsing what its Claude plugin offers. Does it have anything for working with protocols, and if so, what are those tools named?**

It does. Isometric, which describes itself as the agentic certification platform for the industrial economy, lists four protocol tools for its Claude plugin: `protocols_list`, `protocols_get_metadata`, `protocols_get_content` and `protocols_analyze`. All four names start with `protocols_`, which makes them easy to pick out among the 13 tools on Isometric's Claude marketplace listing. No other prefix on that listing has as many tools, since `isometric_docs_`, `openapi_documents_` and `skills_` each have two.